A usage log for streamed Claude Messages API requests can record token counts and search counts from the same object. At the end of an example `claude-opus-5-6` web search stream, that object showed 10682 `input_tokens`, 510 `output_tokens`, 0 for both `cache_creation_input_tokens` and `cache_read_input_tokens`, and one search.

```json
{"input_tokens":10682,"cache_creation_input_tokens":0,"cache_read_input_tokens":0,"output_tokens":510,"server_tool_use":{"web_search_requests":1}}
```

This is the `usage` object of the last `message_delta` event. The number of searches is the `web_search_requests` field within `server_tool_use`.